The Firecrawl plugin has a sign-in step that follows installation in Claude Code. Once the plugin is installed, the user runs the `/mcp` command and signs in to Firecrawl in the browser.

```
/mcp
```

After that, the plugin's slash commands, such as `/firecrawl:scrape` and `/firecrawl:search`, are the way to get started with scraping and searching.